Two failures, one clause: Python code for the Claude API can give a 429 and a 529 separate treatment without writing two `except` blocks. The error type names differ, `"rate_limit_error"` for the 429 and `"overloaded_error"` for the 529, so a comparison on `e.type` splits them after `anthropic.APIStatusError` has caught the response.

```python
try:
    msg = client.messages.create(...)
except anthropic.APIStatusError as e:
    if e.type == "rate_limit_error":
        print("rate limited", e.status_code)
    elif e.type == "overloaded_error":
        print("overloaded", e.status_code)
```